A content lead at a language-learning startup has a list of jobs to automate and wants to know which should run one step after another. Anthropic's "Building Effective AI Agents" guide lists four scenarios suited to sequential orchestration, where agents follow a predetermined path: multi-stage processes with clear linear dependencies and predictable progression, data transformation pipelines where each stage adds value that the next depends on, stages that can't be parallelized, and progressive refinement such as draft-review-polish workflows.

The guide gives two examples. One is generating marketing copy and then translating it into different languages. The other is writing a document outline, validating that the outline meets specific criteria, then writing the full document from the approved outline. The content lead can test each job on her list against those four scenarios.